**Storing data outside the US and Claude Tag plugins**

An organization that stores its data outside the US may find that it can't add plugins to a Claude Tag Bundle, the object that supplies Claude's tools in the Slack workspaces and channels where it's attached. The beta Claude Tag API, open only to Claude Enterprise organizations, groups such customers under "organizations with restricted changes." Non-US data storage is one case that the group includes. Removals deserve care there too, because an organization in this group might not be able to put a removed plugin back.